A developer of a spreadsheet analysis agent has a regression test that has always passed, and she can't tell whether it would notice history being rewritten. She needs to watch it fail once.

On the Claude API, a thinking block fails the prefix check when content before it changes. To provoke that, she runs a session through her own code on a model with preserved thinking, such as `claude-opus-5-6`. Every request sends the beta header `thinking-binding-controls-2026-08-01` and sets `thinking.block_binding.prefix_mismatch_behavior` to `"drop_block"`, with `thinking.type` as `"adaptive"`. That value makes the response list every invalid block instead of stopping at the first.

She then breaks something deliberately, for example by adding a `system` prompt on only the third request. The response's `input_transformations` array should name the thinking blocks located after the change. If it names none, she confirms that the history contains a thinking block at all.